On a Sunday afternoon, a hobbyist wants the smallest possible working version of a houseplant-care adviser. The tools, prompt and integrations are undecided, and she wonders how much must be settled before she can save anything.

Very little. On Claude Managed Agents, the agent object, the persisted configuration that every session references, requires exactly two fields: `name`, a human-readable string, and `model`, the Claude model ID. This is enough for `POST /v1/agents`:

```json
{
  "name": "Plant adviser",
  "model": "claude-opus-5-6"
}
```

Seven other fields are optional: `system`, `tools`, `mcp_servers`, `skills`, `description`, `multiagent` and `metadata`. Because agents are versioned and updated in place, she can add a system prompt or tools to this same agent once she has made those decisions.